`404` on an inclusion proof request tells you that the position you supplied lies outside what the latest published checkpoint covers, and it gives no reason. This applies to `GET /v1/compliance/transparency_log/inclusion` once your organization's Access Transparency log (beta, Compliance API) exists. If the index came from an event the Activity Feed served, the condition is transient: a covering checkpoint follows shortly, so wait briefly and retry. Any other uncovered position, such as an index the feed never served, has no promise of ever being covered.